The admin panel of a sailing route advisor has a help menu with links to Anthropic's in-depth material on Claude Fable 5, 5.1 and 5.2. One template string builds all three links, and a reviewer notices that the 5.2 result is not the address Anthropic lists.

Each of these versions is documented in a system card shared between a Claude Fable model and the matching Claude Mythos model. The three addresses do not fit one template:

- Claude Fable 5.2 and Mythos 5.2 System Card: https://www.anthropic.com/document/claude-fable-5-2-mythos-5-2-system-card
- Claude Fable 5.1 and Mythos 5.1 System Card: https://www.anthropic.com/claude-fable-5-1-mythos-5-1-system-card
- Claude Fable 5 and Mythos 5 System Card: https://www.anthropic.com/claude-fable-5-mythos-5-system-card

The 5.2 address carries a `/document/` segment, whereas the 5.1 and 5 addresses have none. Storing the three full URLs in place of the template fixes the menu.